A manufacturing engineer keeps the step-by-step process for each part, with its expected setup and run times, and wonders how that information reaches a merged plant dataset.

The data-consolidate skill in Anthropic's Claude for Manufacturing plugin calls this input routings: the operations, work centers, and setup and run standards per part and revision. Where routings come from depends on the ERP, the plant's business system.

With NetSuite, they come by connector where manufacturing routings are licensed. Otherwise they come from an ERP export or an Excel sheet dropped in, as CSV or XLSX. Infor M3 always takes the export for routings, so an engineer at an M3 plant should plan to supply a file even when M3 is connected. The skill notes that routings are often a spreadsheet someone keeps, and it counts that as a complete input.